# Design note: a status pane that survives module reloads

**Goal.** We're writing a Claude Code mod, a plugin with JavaScript hooks, whose pane shows two things: a value from outside the session that changes continually, and a filter that the user picks. We edit the module often, and each edit reloads it, so the design has to tolerate reloads.

**The outside value: redraw on a timer.** Nothing in Claude Code signals that the outside value moved, so we schedule redraws ourselves. The timer starts in `session.start`:

```javascript
on('session.start', async ($, e, next) => {
  $.clock.every(1000, () => $.ui.invalidate('ui.render'))
  return next(e)
})
```

The first argument counts milliseconds, so `1000` makes Claude Code run our `ui.render` hook, which returns the pane's content, once per second. Should the module gain other startup work, it shares this hook with the `$.clock.every` line.

**Timers across reloads.** A reload ends the running timer, and the module's new instance begins one of its own. Ten edits therefore don't leave ten timers running.

**The filter: keep it in `$.state`.** The drawing depends on the filter, and losing it on every edit would be a nuisance. `$.state` is meant for this case: values a drawing relies on that should survive a reload. It also simplifies the callback that changes the filter. A write to `$.state` redraws every site that reads the value, so that callback needs no `$.ui.invalidate('ui.render')`.

**Accepted limitation.** The filter lasts only as long as `$.state` does. It's gone when the session ends, and also when the user runs `/clear`, `/resume`, or `/branch`. We accept that the user picks the filter again after any of these.